A greeting-card maker for iOS 27 wants only the verse from Claude. Its developer hopes to name a string, such as three dashes, at which generation halts, and currently trims the reply by hand.

That Messages API feature is stop sequences. A `LanguageModelSession` running Claude through Claude for Foundation Models, the beta Swift package, cannot be given them, because Apple's provider protocol has no representation for them. Structured output is available and can hold just the verse: annotate a type with `@Generable` and request it with `generating:`.

```swift
@Generable
struct Card {
  @Guide(description: "The verse") var verse: String
}

let response = try await session.respond(to: "Write a birthday verse.", generating: Card.self)
print(response.content.verse)
```

The model's capabilities must include structured output, as all compiled-in model constants do; otherwise the package throws `LanguageModelError.unsupportedGenerationGuide`.